**`BetaDeletedSkillVersion`**

`BetaDeletedSkillVersion` is the object returned by Delete Skill Version, the Claude API endpoint in the beta reference that handles `DELETE /v1/skills/{skill_id}/versions/{version}`. The example 200 response has three fields: `id`, `skill_version_id` and `type`, with `type` set to `skill_version_deleted`.

```json
{
  "id": "id",
  "skill_version_id": "skill_version_id",
  "type": "skill_version_deleted"
}
```